An outbound traffic check for a self-hosted Claude Managed Agents server compares two things. One is a record of the hosts that your deployment uses for each destination that the server is documented to contact, such as its inference provider (the service answering model calls), its database, and the MCP servers and Git hosts that you allow. The other is your egress proxy or firewall log. What you search the log for is any host missing from your record.